**Claude asked my Ruby MCP client to use a tool. How do I run it, read the output, and notice when it failed?**

Run it with `@mcp_client.call_tool`, as the Ruby client in the Model Context Protocol (MCP) "Build an MCP client" tutorial (docs version 2026-07-28) does. Both the output and the error flag sit under the `"result"` key, so use `dig` to reach them. Here `tool_use` is the tool request block from Claude's response:

```ruby
result = @mcp_client.call_tool(name: tool_use.name, arguments: tool_use.input)

is_error = result.dig("result", "isError") == true
tool_result_content = result.dig("result", "content")
```

The `content` value is a list of block types, and the tutorial client forwards only the text ones. Check `isError` on each result and pass it to Claude as `is_error` instead of expecting a failing tool to raise an exception.